Devraj manages a small sales team. While customizing a plugin, he has picked two connectors his reps need, but neither is hooked up to his account yet, and he wants a simple way to add them.

The cowork-plugin-customizer skill, part of the cowork-plugin-management plugin in Anthropic's anthropics/knowledge-work-plugins repository, describes `suggest_connectors` for this moment. The tool displays Connect buttons that let users install or connect MCPs, the connectors listed in the MCP directory. Its input is an array of directory UUIDs:

```json
{ "directoryUuids": ["uuid1", "uuid2"] }
```

Each UUID comes from the `directoryUuid` field of a `search_mcp_registry` result. The output of `suggest_connectors` is rendered UI with a Connect button for each MCP, so Devraj's two UUIDs would produce two buttons.